**Preventing unanswered tool calls after an error**

An error can occur while a Claude Messages API loop is holding a `wait` call, that is, delaying the answer until background work finishes or time runs out. Had the response already been saved, the history would contain a `tool_use` block with no matching `tool_result`. A loop for async tools avoids this by postponing the save. It gathers a result for every call in the response, and only then writes the response to `messages`. Anthropic's Python example therefore calls its storing helper, `add_response`, after the hold and after all answers are built.